Skill and command loading in Claude Code became stricter about names in version 2.1.299 (October 14, 2026). A skill or command whose file or folder name contains hidden characters, direction-changing characters, blank-like characters, `<` or `>` stopped being offered until it is renamed. A `name:` value that contains such characters is ignored.